**Q: We run lots of short-lived MCP servers behind a central auth service, and adding WWW-Authenticate to 401s is really painful. Is it still mandatory?**

Under SEP-985, the Model Context Protocol (MCP) proposal created on 2025-07-16, it is not. Servers are not required to emit the WWW-Authenticate header when doing so is infeasible, and clients then look for protected resource metadata at `/.well-known/oauth-protected-resource`.

Sending the header remains encouraged, and the proposed wording is that servers SHOULD return it. Doing so reduces client complexity and enables future extensibility. One example is incremental authorization: a client requests a tool, needs additional scopes, and receives a WWW-Authenticate challenge indicating those scopes. Because SEP-985 is a Final, historical record of the accepted design, confirm the present rule in the current MCP specification and its changelog.